**Worked example: a Docker Compose rollback of self-hosted Claude Managed Agents**

An operator runs self-hosted Claude Managed Agents on Docker Compose and needs to return to 0.18.0, the release that ran before the latest upgrade. Since upgrading, she has removed a role from one group, replaced a credential, turned on the egress gateway and set a memory limit on the server.

She begins in the new Compose directory and saves copies of `.env` and `compose.config.yaml`. Repeating the upgrade would overwrite both, and they might hold her only copy of a secret. She then opens the two files of the same names in the old Compose directory, where the stack ran before the upgrade. She works from these because the old server can't start with settings from a later release.

Those files describe access as it stood earlier, so she brings them up to date:

- She replaces `auth.issuers`, the sign-in issuers, with the current value. With the stale value, one person might be able to pass as another.
- She removes the group's role, and she checks for anything else that the new files don't allow, such as an allowed host.
- She enters the replacement credential.
- She turns on the egress gateway, since sandboxes would otherwise get their earlier network access back.

Next, she repeats the current memory limit on the server's service in the old `docker-compose.yml`. A session that has outgrown the old release's limits would end permanently at its next turn.

One of her environments has its own list of hosts. Releases 0.18.0 and earlier ignore such lists, along with any changes to what a role may do, so she enforces those limits in the firewall or identity provider.